Each configuration in a measured latency search on the Claude API (a model, an effort level and a thinking setting taken together) has its own accepted effort levels. A set of latency changes that runs across several configurations cannot simply carry one group of effort values everywhere. The setting affected is per-message effort, which is reset to each configuration's accepted levels before the combination runs on it.